**Q: I heard Wondr Health swapped its human coaches for a Claude bot called Wonda. Is that what happened?**

No. Wonda is an AI-powered coaching layer designed to extend Wondr Health's human coaches, and it does not replace them. Wondr Health, which runs a weight management program offered through employer benefits, built Wonda with Blank Metal, an AI-native engineering firm, over a three-sprint engagement. Claude powers it through Amazon Bedrock. Its scope was also limited when Anthropic published its case study: the first phase reshapes onboarding, one of the program's most critical moments, and that phase had been built and tested and was heading into a beta rollout.